An elevator-maintenance company's uploader deletes its record of an attempt whenever the server answers with a temporary failure, on the theory that the upload never happened. After one such failure, technicians could not use the new skills, yet the version existed.

The response was a `503` whose `error.details.error_code` was `registration_pending`. In the Plugins API for Claude Enterprise organizations, that code describes a partial result: the files were stored, but the plugin's skills could not yet be made available to members.

The uploader should give this code its own state, such as "stored, skills not yet available", and keep its record. It should not resend automatically either. Uploads are not among the requests that are safe to repeat, because after a `500`, a `503`, or a lost response the upload might have been stored.